**`builtinToolPolicy`: accepted tool names (Claude Desktop)**

`builtinToolPolicy`, a Claude Desktop managed configuration key, began in v3.1623.0 (2026-10-20) to accept every built-in tool name published by that release's Claude Code, for example `CronCreate` or `LSP`. Earlier releases behaved differently: each name that they did not know was dropped with a configuration error. If dropping names left none, the earlier release asked before each tool that it knew.